**Q: I administer Claude Code for our company. Since local scope has top priority, can a developer's own entry override an MCP server we provide centrally?**

Local scope isn't the top once managed settings are involved. An MCP (Model Context Protocol) server that your organization supplies through the `managedMcpServers` managed setting outranks local, project and user scope, plugin-provided servers, and claude.ai connectors. If any of those duplicates your server, Claude Code connects using the organization's definition. This behavior needs Claude Code v2.1.259 or later, so confirm which version your developers run before you depend on it.